**A latency target that advice must never break**

An agent with a strict latency or spending limit cannot rely on politely asking its advisor model to be brief, since a prompt request is only a preference. That situation calls for `max_tokens` inside the advisor tool definition (type `advisor_20260301`, a beta Messages API tool through which an executor model gets strategic guidance from a stronger model). When the goal is merely shorter advice and a plan cut off mid-thought would be the worse outcome, a brevity line in the prompt fits better. Both controls can be used in the same request.